**Unpushed work lost in a restart**

Restart a Claude Code self-hosted runner at default settings while a turn is in progress, and that turn is cut off. The cloud session continues on a different runner, but its unpushed work doesn't come along. The cause is that the runner waits zero seconds for running turns by default. Avoiding this in a rolling restart takes two changes: lengthen the stop timeout (`terminationGracePeriodSeconds` on Kubernetes, `stop_grace_period` on Docker Compose) and give `--drain-wait-sec` a value above `0`. These runners serve self-hosted environments, in public beta for Team and Enterprise plans.